**We've just added a connector for our internal MCP server. The Claude Enterprise MCP tunnel's client log looks healthy, so is there any reason to bother a coworker for a test?**

Yes. The `relay authenticated` lines in the tunnel client log don't prove that the connection is current or that the domain and certificate are correct. Once a server has a connector, test the tunnel with a real tool call.

Ask a member of your organization to find the connector in their connector settings in claude.ai and click **Connect** to sign in. They then ask Claude to use one of the connector's tools. Within 2 minutes of that call, look for a `request completed` line in the `mcp-proxy` log. Research preview tunnels support this test procedure only on release 3.0.0 or later.